Mei-Ling's Model Context Protocol (MCP) server prints badges in one of three colors. It works with hex codes, but customers shown "#FF0000" have no idea what they are choosing.

A single-select enum in a form mode elicitation schema fits her case. Form mode elicitation is how an MCP server collects structured answers through the client, and a single-select enum is a property with `"type": "string"` that offers one pick from a fixed list. When the values are readable as they are, a plain list is enough: `"enum": ["Red", "Green", "Blue"]`. When each value needs a label, the property uses `oneOf`, pairing a `const` value with a `title`. Mei-Ling needs the titled variant inside the `properties` of her `requestedSchema`:

```json
{
  "type": "string",
  "title": "Color Selection",
  "oneOf": [
    { "const": "#FF0000", "title": "Red" },
    { "const": "#00FF00", "title": "Green" },
    { "const": "#0000FF", "title": "Blue" }
  ],
  "default": "#FF0000"
}
```